**What does a Claude Code hook with `type: "prompt"` actually run? Is it a shell script under the hood?**

No shell command is involved. A prompt-based hook in Claude Code hands the judgment to a language model instead of executing Bash. When the hook fires, three things happen in order. Claude Code sends the hook input (the JSON context describing the event) together with your prompt to a Claude model, by default the model Claude Code uses for background functionality. That model replies with structured JSON containing a decision. Claude Code then processes the decision automatically. Not every event accepts this hook type: `Stop`, `PreToolUse`, and `UserPromptSubmit` do, while `Setup`, `SessionStart`, and `Notification` do not.